Claude Fable 5.2 is identified by one of two model ID strings, depending on the platform. The ID `claude-fable-5-2` applies on the Claude API, Microsoft Foundry, Claude Platform on AWS, and Claude Models on Google Cloud, in both the Google managed and the Anthropic managed offerings. Amazon Bedrock (bedrock-runtime) is the exception, because there the model goes by `global.anthropic.claude-fable-5-2`.